# Setup Checklist Before Publishing a TypeScript Server to the MCP Registry

Use this list to get a TypeScript Model Context Protocol (MCP) server ready for `mcp-publisher`, the official CLI tool that publishes servers to the MCP Registry.

- [ ] **Accept the preview status.** Until general availability, the Registry may see breaking changes or data resets. Issues go to https://github.com/modelcontextprotocol/registry/issues.
- [ ] **Install Node.js**, since the server is written in TypeScript.
- [ ] **Have an npm account.** Only package-based servers need one.
- [ ] **Have a GitHub account** for GitHub-based authentication. The Registry supports multiple authentication methods, and this list uses GitHub for simplicity.
- [ ] **Have a server.** Anyone without one can follow along with `weather-server-typescript`, a sample in the `modelcontextprotocol/quickstart-resources` repository:

```bash
git clone --depth 1 https://github.com/modelcontextprotocol/quickstart-resources.git
cp -r quickstart-resources/weather-server-typescript .
rm -rf quickstart-resources
cd weather-server-typescript
```

- [ ] **Personalize the sample's `package.json`** so that its name, version, description and repository reflect your information:

```diff
 {
-  "name": "mcp-quickstart-ts",
-  "version": "1.0.0",
+  "name": "@my-username/mcp-weather-server",
+  "version": "1.0.1",
   "main": "index.js",
```

```diff
   "license": "ISC",
-  "description": "",
+  "repository": {
+    "type": "git",
+    "url": "https://github.com/my-username/mcp-weather-server.git"
+  },
+  "description": "An MCP server for weather information.",
   "devDependencies": {
```

- [ ] **Add the `mcpName` verification property to `package.json`, then build and publish the package to npm.**
- [ ] **Confirm the release** by visiting the package's npm URL. For the name above, that is https://www.npmjs.com/package/@my-username/mcp-weather-server.